**Workload identity for the Kubernetes server chart**

Workload identity is the way a self-hosted Claude Managed Agents server on Kubernetes obtains a cloud credential, since the server chart passes along no AWS, Google Cloud, or Azure variables. Create a service account that carries your cloud's workload identity annotation, which the chart's `values.yaml` names, and put that account's name in `server.serviceAccountName`. Azure Kubernetes Service additionally needs `server.azureWorkloadIdentity` set to `true`. Docker Compose installs work differently: there you pass each credential variable and file to the server.